**Q: Multiple clients, one AI Governance Legal plugin. It keeps their context apart, correct?**

Correct. The AI Governance Legal plugin in the Claude marketplace has a skill called `matter-workspace` for this purpose. It supplies file-management logic that keeps one client's or engagement's context separate from every other. The skill manages matter workspaces through five actions: new, list, switch, close, or detach (practice-level). For example, you could start a new workspace for an engagement, list the workspaces you have, switch to another client's workspace, and close one when you are finished with it.